**Which value wins when a Go host list is set twice in a Claude Code cloud environment**

An environment variable configured on a Claude Code cloud environment overrides what the setup script writes for the same Go setting, so a module host added only to the script has no effect while the variable lacks it. The setting is `GOPRIVATE`: when it appears among the environment variables, the hosts belong there as well. In the setup script, the line goes ahead of anything that downloads modules, with several hosts separated by commas:

```bash
go env -w GOPRIVATE=go.example.com
```

Go doesn't verify those hosts against `sum.golang.org`, so name trusted hosts only.